A new IT hire at a chain of climbing gyms has an AWS KMS key ARN and two logins, one for the Claude Console that runs the class-booking chatbot and one for claude.ai, where staff work. He can't tell which site takes the key.

Each product has its own page for customer-managed encryption keys (CMEK), which encrypt Claude data under your key.

For the chatbot on Claude Platform, use the **Encryption keys** section of the Console's Data retention page, as an Organization Admin: https://platform.claude.com/data-controls/retention#encryption-keys

For Claude Enterprise, open **Organization settings** in claude.ai, go to **Data and privacy**, and find **Encryption keys**, as an Owner or Primary Owner: https://claude.ai/admin-settings/data-privacy-controls

Adding the key on Claude Enterprise applies to the whole organization and can't be undone. On Claude Platform, attaching it to a workspace is likewise permanent.